**Q: We use Claude Platform on AWS. To delete a skill version, do I send a bearer API key to api.anthropic.com the usual way?**

On Claude Platform on AWS the request goes to a regional AWS host, is signed with SigV4 (AWS request signing) using your AWS credentials, and includes a workspace ID header:

```bash
curl https://aws-external-anthropic.$AWS_REGION.api.aws/v1/skills/$SKILL_ID/versions/$VERSION \
    -X DELETE \
    -H 'anthropic-version: 2026-10-21' \
    --aws-sigv4 "aws:amz:$AWS_REGION:aws-external-anthropic" \
    --user "$AWS_ACCESS_KEY_ID:$AWS_SECRET_ACCESS_KEY" \
    -H "x-amz-security-token: $AWS_SESSION_TOKEN" \
    -H "anthropic-workspace-id: $ANTHROPIC_AWS_WORKSPACE_ID"
```

The `--aws-sigv4` option signs for the `aws-external-anthropic` service in your region, `--user` supplies the access key pair, `x-amz-security-token` carries the session token, and `anthropic-workspace-id` names the workspace. The path is the Delete Skill Version path, with the skill's ID and the version to delete.